**Q: How do I stop my Claude Code plugin's hook and monitor commands from splitting a path that has spaces in it?**

Keep each substituted path, such as `${CLAUDE_PLUGIN_ROOT}` (the plugin's install location), a single argument. The method depends on the kind of command.

For hook commands, use exec form, where arguments are listed in `args`. Each path is then one argument and needs no quoting.

For shell-form hooks, whose `command` string is passed to a shell, and for monitor commands, wrap the variable in double quotes so a path with spaces stays one word. Inside JSON the quotes have to be escaped:

```json
"command": "\"${CLAUDE_PLUGIN_ROOT}\"/scripts/process.sh"
```